**I assumed Claude just scales the long side down to the maximum edge. Why do my predicted dimensions not match?**

The edge length is only part of the test. In Anthropic's reference Python helper, a size must pass three checks: width and height, each rounded up to a multiple of 28, stay within `max_edge`, and the visual token count (one token per 28x28 pixel patch) stays within `max_tokens`.

```python
import math


def count_image_tokens(width, height):
    return math.ceil(width / 28) * math.ceil(height / 28)


def resized_size(width, height, max_edge=1568, max_tokens=1568):
    def fits(w, h):
        return (
            math.ceil(w / 28) * 28 <= max_edge
            and math.ceil(h / 28) * 28 <= max_edge
            and count_image_tokens(w, h) <= max_tokens
        )

    if fits(width, height):
        return (width, height)
    if height > width:
        resized_h, resized_w = resized_size(height, width, max_edge, max_tokens)
        return (resized_w, resized_h)

    aspect_ratio = width / height
    lo, hi = 1, width
    while lo + 1 < hi:
        mid = (lo + hi) // 2
        if fits(mid, max(round(mid / aspect_ratio), 1)):
            lo = mid
        else:
            hi = mid
    return (lo, max(round(lo / aspect_ratio), 1))
```

Dimensions that pass come back untouched. Anything else triggers a binary search along the long edge for the biggest aspect-preserving size that passes. The result is Claude's exact resized size before padding. The defaults are standard-tier limits; high-resolution-tier models use `max_edge=2576, max_tokens=4784`.